# Decision guide: where to run a program that uses a Claude Console API key

Anthropic-hosted Claude Code cloud sessions with **None** or **Limited** network access block some Claude API calls made with another organization's credential, starting the week of December 14, 2026. Console keys fall in that group. Work through these questions in order.

**Can the program run somewhere else?** If so, run it on your machine, in CI, or on your servers, and keep using the key there.

**Does it create or change Managed Agents resources?** Then it belongs outside the session. Many of those requests, including ones that send session events or run a deployment, fail no matter which organizations you allow.

**Must it run in the session?** Allow organizations on the **Capabilities** page. On Pro, Max, and Ultra, that page is **Settings > Capabilities**. On Team and Enterprise, an Owner makes the change at **Organization settings > Capabilities**. Two options exist:

| Option | Keys allowed | Risk |
| :- | :- | :- |
| **Trusted organizations for sandboxes** list, if the page shows it | Only from organizations you name | Malicious code in a sandbox could send data to a listed organization, so add only ones you trust |
| **Allow API keys and sign-ins from any organization** | From any organization | Not recommended: everyone in the claude.ai organization loses the protection that blocks other organizations' credentials |

Both options reach beyond Claude Code. The list also covers Cowork cloud sessions, Claude Tag, and code execution in Claude chats. The any-organization setting affects Claude Code cloud sessions and cloud scheduled tasks, Cowork cloud sessions started by a person, schedule, or trigger, Claude Tag in Slack, and code execution in Claude chats.

**Is neither option offered, or do calls still fail?** Run the program outside the session.